Legacy ZDR (Legacy Zero Data Retention) determines where Enterprise Frontier Safeguards (EFS, in beta) runs on Claude Platform for a company that has or needs a Business Associate Agreement (BAA). A company with Legacy ZDR runs EFS in a new organization, whether or not its BAA coverage relies on Legacy ZDR, and contacts its Anthropic account team about that organization before accepting the terms. A company with no Legacy ZDR runs EFS in an organization where no workspace has protected health information (PHI).